An equity research intern knows a company's ticker symbol but has no idea where to find its official annual report, and her supervisor also wants the latest quarters.

Step 1 of the SEC Filings Data Extraction Reference, a file in the 3-statement-model skill of the model-builder plugin in Anthropic's anthropics/financial-services repository, answers this by pointing to SEC EDGAR. The URL pattern for 10-K filings is:

```
https://www.sec.gov/cgi-bin/browse-edgar?action=getcompany&CIK=[TICKER]&type=10-K
```

She puts the company's ticker where `[TICKER]` stands. For quarterly data, the reference says to use `type=10-Q` instead, which gives:

```
https://www.sec.gov/cgi-bin/browse-edgar?action=getcompany&CIK=[TICKER]&type=10-Q
```

Only the `type` value changes between the two searches. Locating the filing is the first of the reference's six steps, and identifying the reporting currency follows it.